An absent `thinking` field means different things depending on the model that receives the Messages API request. On Claude Sonnet 4.6, Claude Sonnet 4.5, Claude Sonnet 4 and Claude Haiku 4.5, such a request runs without thinking. Claude Sonnet 5.6 runs the identical request with thinking turned on, and it returns no error to signal the difference. Dropping the field (`Thinking` in the C# and Go SDKs) is valid on Claude Sonnet 5.6, but it is not a way to avoid thinking on that model.